**`<thinking>` and `<correctness>` tags in the grader prompt**

`<thinking></thinking>` and `<correctness></correctness>` are the two output tags requested by the grader prompt in the Claude Cookbook recipe "Building evals" (March 3, 2024), where Claude scores eval answers against a rubric of criteria. The first holds Claude's reasoning about whether the answer meets the rubric. The second follows it and holds one label, either 'correct' or 'incorrect'. The instruction reads:

```text
First, think through whether the answer is correct or incorrect based on the rubric inside <thinking></thinking> tags. Then, output either 'correct' if the answer is correct or 'incorrect' if the answer is incorrect inside <correctness></correctness> tags.
```